An average efficiency gain of around 60% across patent workflows, and above 90% for some customers, is what users of a Claude-based patent platform reported. The size of the gain varies with the workflow and with how a given team uses the tool. Higher matter volume, faster turnaround and more client time are where firms spend that capacity. These customer-reported figures concern Solve Intelligence and appear in Anthropic's case study of it.